Lower cost and shorter processing time are available on Claude Platform when a request reuses a prefix that a recent request already cached, which is the job of prompt caching. A tutoring chat that gains messages on every turn can get this by setting `cache_control` once, at the top level of the request. The breakpoint then lands on the last block that can be cached and advances with the conversation. This mode is named automatic caching.